**Q: I got a 409 back while creating a Zoom account for a new hire through the API. My guess is that the address is already registered. Is that it?**

Yes. According to the "User and Meeting Creation Chain" guide in the partner-built Zoom plugin (anthropics/knowledge-work-plugins on GitHub), a 409 Conflict when creating a Zoom user means that the user's email already exists. The guide gives two ways out. You can use the existing user instead of creating another one, or you can send the creation request, `POST /users`, with a different email. The guide treats badly formed user data as a separate case, reported as 400 Bad Request.